Marcus maintains an internal dashboard for a retail company and wants it to show, for each access group in the Anthropic organization, its identifier and when it was made or last changed. He asks whether he has to type these values into the Terraform configuration.

He cannot set them; he reads them. The `anthropic_rbac_group` resource in the Anthropic Terraform provider (public beta) exposes five read-only attributes for an RBAC Group, meaning a role-based access control group:

- `id` (String) is the ID of the RBAC Group.
- `created_at` (String) is an RFC 3339 timestamp of when the group was created.
- `updated_at` (String) is an RFC 3339 timestamp of its last update.
- `role_ids` (List of String) holds the RBAC Role IDs attached to it.
- `source_type` (String) records how the group was created.

For the dashboard, `id`, `created_at` and `updated_at` supply what Marcus needs.